**Can different teams get different models on Claude Enterprise? And what about someone who belongs to two roles?**

Organization model restrictions, managed in the claude.ai admin console, work at two levels. Disabling a model for the whole organization takes it away from members, with one exception: in Chat and Cowork, the setting for **Auto** can override that. Role-level access lets you grant different models to different custom roles, which is how you give teams separate sets. A member holding several roles isn't limited to the overlap; a model is usable as long as any one of their roles grants it. Claude Code needs v2.1.187 or later for these restrictions, and Haiku models can't be disabled.